**How long a `claude remote-control` server keeps working after a failed renewal**

The server that Claude Code starts with `claude remote-control` holds a credential that expires, and it renews that credential with your claude.ai login. If the login can't be used for the renewal ahead of expiry, a warning shows up in the server's terminal. Its final sentence gives the time remaining on the current credential, in wording such as "The connection keeps working for about 26 hours", or reports that the credential has already expired. The warning begins `Remote Control could not renew this computer's connection`.